Where should an author explain when an Agent Skill applies, and where should the how-to steps go? The steps and other implementation details belong in the rest of `SKILL.md`. The information about when the Skill applies has to be available at selection time, when Claude may be choosing among 100+ Skills, and it has to be detailed enough to settle that choice. It goes in the `description` field, and since a Skill gets just one such field, all selection cues must fit there.